**Design note: what an admin controls when Claude Science app work moves to Claude**

*Who chooses the work.* Members do. A member opens claude.ai/move-claude-science on the computer where they used the standalone Claude Science app and picks the work to add to Claude Science (beta) in Claude. The selection can include work from another organization or account if it is stored on that computer, such as projects from an individual plan used before the team's plan. Some organizations' work can't be added to another organization.

*What the admin's switch covers.* Turning off **Allow members to add previous Claude Science app work** blocks work from entering the admin's own organization. The blocked work stays where it is, and members can add it later if the setting is turned on. Organizations with HIPAA compliance enabled have a deadline, since they can't add work after March 31, 2027.

*What the switch doesn't cover.* It has no effect on work going elsewhere. A member can still add the organization's app work to another organization or account that they use, and that copy follows the settings of the organization or account that received it.

*Where added work is kept.* Added work is stored in the organization's Claude account, and anything not added remains in its current location. Retention differs by plan:

- **Team:** added copies are kept under Anthropic's standard data retention practices.
- **Enterprise:** added projects, along with the chats inside them, follow the organization's data retention settings for projects. Artifacts, skills, memories, and other items may follow different rules.